**Choosing a beta value for user profiles in C#**

An older response format, one that the Anthropic C# SDK's types did not describe, came back when a caller passed `user-profiles-2026-08-18` or `user-profiles-2026-09-04` as of version 13.18.0 (2026-12-07). To read or write attestations, where an object set a value and null withdrew one, a caller had to pass `platform-efs-attestation-2026-11-05` instead. Eligibility list methods included that value automatically. The beta user profile field it unlocked was `policy_attestations`.